An approval step has to be planned into a Rust application whose Claude Managed Agents (beta) tool calls can pause. Its event-streaming loop responds to each paused call by asking a person or applying the application's own rule; it denies when no one is watching and never allows every paused call. Pauses like these can occur under the `auto` permission policy, which the toolset receives as `BetaManagedAgentsPermissionPolicy::auto()`.

```rust
let toolset = BetaManagedAgentsAgentToolset20260401Params::new().default_config(
    BetaManagedAgentsAgentToolsetDefaultConfigParams::new()
        .permission_policy(BetaManagedAgentsPermissionPolicy::auto()),
);
```